**Q: Checking the work-order JWT's expiry in my Claude Code `spawn-runner` hook. Compare `exp` against the system time?**

Compare it against `CLAUDE_RUNNER_ORDER_SERVER_TIME` instead of the local clock, so the check tolerates clock skew. The work order is the signed JWT that a newly spawned runner registers with, and the hook finds it in the file named by `CLAUDE_RUNNER_WORK_ORDER_FILE`.

`CLAUDE_RUNNER_ORDER_SERVER_TIME` holds the server time taken from the HTTP `Date` header of the poll response the orchestrator received. The variable is empty when the gateway omitted that header, so your script has to account for an empty value. This concerns on-demand runners in Claude Code self-hosted environments, which are in public beta on Team and Enterprise plans.